**We're updating our MCP client for server-side SSE disconnects, but plenty of servers we connect to are older. Will the upgrade break those?**

According to SEP-1699, it won't. That Model Context Protocol (MCP) proposal, created on 2025-10-22 and titled "Support SSE polling via server-side disconnect", lets servers on the Streamable HTTP transport close a server-sent events (SSE) connection before sending the response. For the pairing of a new client with an old server, its backward compatibility analysis states that there are no changes and no backward incompatibility.

The opposite pairing, an old client with a new server, is the one that carries a condition: the client needs proper SSE resuming logic already. This assessment covers the design as accepted, and the current MCP specification is authoritative for later changes.